**Twenty percent off input and output, eighty percent off cache reads**

A 20 percent reduction on input and output tokens, plus an 80 percent reduction on tokens read from the prompt cache, separates two Claude Fable versions. The older one, Claude Fable 5 (`claude-fable-5`), bills $10 USD, $50 USD and $1 USD per million tokens for input, output and cache reads. The model with the lower rates of $8 USD, $40 USD and $0.20 USD, in the same order, is Claude Fable 5.2 (`claude-fable-5-2`).